# Briefing: the `plugin.json` fields that present a Claude Code plugin

Five fields in a Claude Code plugin's manifest, `plugin.json`, say what the plugin is called, what it does, how it is categorized, who made it and where to read more. The guidance here comes from the manifest reference in the plugin-dev plugin's plugin-structure skill.

**`name`.** This required kebab-case string (lowercase words joined by hyphens) is the plugin's unique identifier. It is used for plugin identification in Claude Code, for conflict detection with other plugins and, optionally, for command namespacing.

**`description`.** A short string explains the plugin's purpose and functionality, with a recommended length of 50-200 characters. Authors are advised to say what the plugin does rather than how, write in active voice, mention key features or benefits, and stay under 200 characters for marketplace display. One good example reads "Integrates with Jira for automatic issue tracking and sprint management".

**`keywords`.** An array of strings supports discovery and categorization. The recommendation is 5-10 entries that include common search terms and do not repeat the plugin name. Suggested categories are functionality (`testing`), technologies (`typescript`), workflows (`ci-cd`) and domains (`devops`).

**`author`.** Either an object or a single string in the form `"Name <email> (url)"` is accepted. In the object, only `name` is required; `email` and `url` are optional. The field provides credit and attribution, a support contact, marketplace display and community recognition.

**`homepage`.** A URL string leads to a documentation site, project homepage, detailed usage guide or installation instructions. Source code belongs in `repository`, a personal website in `author.url`, and an issue tracker in the documentation itself.